**`API_TIMEOUT_MS` in Claude Desktop**

`API_TIMEOUT_MS` is a timeout variable that Claude Desktop sets itself for local sessions in the Code tab. A local session gets `900000`, which is 15 minutes. To work with a longer timeout, leave the desktop app for that work: install the Claude Code CLI, set the variable in your shell, and run `claude` in your terminal. This example, for a shell that uses `export`, asks for 30 minutes:

```bash
export API_TIMEOUT_MS=1800000
claude
```